PDF Support is the Claude Platform capability that accepts PDF documents as input to Claude through the Claude API. It comes with a stated set of handling capabilities and with limits, and an application should be designed around both. The page at `https://platform.claude.com/docs/en/build-with-claude/pdf-support.md` describes what the feature can handle, where its limits lie, and gives examples of its use.